A cloud consultant is writing a briefing on Claude Fable 5.2 for a wide range of clients. A reviewer leaves a comment in the margin asking whether Anthropic has anything for companies that cannot easily let it hold their data.

The offering to describe is Enterprise Frontier Safeguards (EFS). Anthropic is introducing EFS for organizations whose privacy or regulatory obligations make Anthropic-held data retention difficult. The need arises because Claude Fable 5.2, Fable 5.1, and Fable 5 are Covered Models, a designation for models whose capabilities warrant additional safeguards, and their prompts and completions are retained for at least 30 days by default.

The consultant can note that EFS pairs automated safety monitoring with an option to hold retained monitoring data in cloud infrastructure the customer controls. The briefing should also give the timing: EFS rolls out in phases beginning in Fall 2026.